A cosmetics export manager plans to sell under an English brand name in South Korea and Thailand, and so far has checked only English soundalikes. The `/ip-legal:clearance` trademark skill in Anthropic's claude-for-legal repository says that when non-English-speaking jurisdictions are in scope, an English-only phonetic sweep misses the most common source of cross-border conflicts. It has Claude add three checks: translation equivalents (the mark translated into the relevant languages), transliteration (the mark written in the relevant script: Cyrillic, Chinese/Japanese/Korean, Arabic, Hangul, Thai), and script variations (non-Latin-script registrations that sound like the proposed mark when romanized). If Claude cannot do this analysis, the skill tells it to say: "Cross-language phonetic and translation-equivalent analysis not performed — this is the most common source of cross-border conflicts. A clearance search in [jurisdiction] should include it."